**Q: We tried showing elapsed time to our Claude agent and saved nowhere near half. Did we do it wrong?**

Possibly not, since the saving depends heavily on the workload. Confirm first that you made both changes: displaying elapsed time on every request and telling the agent that time matters.

The big figure comes from DRACO research tasks, where a single Claude Opus 5.5 agent at `medium` effort took 47% less time and cost 60% less on the typical (median) task. Anthropic's other two test sets gained far less: 14% less time on HLE and 7% less on an internal physics set.

Scores paid for it, falling 4.1 points on average on DRACO and 3.0 points on physics. If you need deeper cuts, lowering effort to `low` saved more time and cost than these changes did, but it lost more score.